Attestation is the main job of the Get effective organization settings endpoint in Anthropic's Compliance API. You call it for one linked organization under your parent organization and compare the returned values with the baseline you have documented. It covers retention windows, content redaction, single sign-on enforcement, the IP allowlist, and session-duration controls. The person or script doing the comparison does not need administrator Console access to read these values.